# Team conventions for long replies with the Anthropic Rust SDK

These rules cover a documentation generator that calls Claude through the Anthropic Rust SDK. The SDK is in beta, so minor releases before 1.0 can include breaking changes.

**Rule 1: stream any request with a large output limit.** The SDK returns an error for a non-streamed request whose `max_tokens` is large. Background jobs that want only the end result still stream:

```rust
let params = MessageCreateParams::builder()
    .model(Model::ClaudeOpus5_6)
    .max_tokens(64_000)
    .messages([question])
    .build();
let stream = client.messages().create_stream(params).accumulate().await?;
let message = stream.final_message().await?;
```

**Rule 2: show progress from events.** Interactive commands pull events one at a time with `try_next()` as they arrive. `text_delta()` gives back an `Option`, so the code unwraps it with `if let`:

```rust
while let Some(event) = stream.try_next().await? {
    if let Some(text) = event.text_delta() {
        print!("{text}");
    }
}
```

The `stream` binding is declared `let mut` for this loop.

**Rule 3: cancel by dropping.** When a user abandons a preview, the code drops the stream, which cancels it. An unfinished `create()` call is canceled the same way.

**Rule 4: state the retry count when it differs from the default.** Left alone, the SDK allows two retries, for three attempts in total. A client that should fail on the first error is built with `ClientBuilder::from_env().max_retries(0).build()?`. A short, non-streamed call that deserves extra tries sets its own number with `client.messages().create(params).max_retries(5).await?`.